**Questions and answers: audit, middleware and architecture in the MCP Enterprise IG**

The Enterprise Interest Group (Enterprise IG) is a Model Context Protocol (MCP) community group in which practitioners describe what production deployments still need from the protocol.

*Does the group work on logging of tool calls?*
Yes, as an exploration. Standardized audit trail formats for MCP tool invocations are part of its audit, observability and compliance scope. So is integration with observability platforms and enterprise SIEM (security information and event management) systems.

*Which compliance frameworks come up?*
The group looks at generating evidence for SOC 2, HIPAA, GDPR and the EU AI Act. It also covers sector-specific patterns. In healthcare, examples are PHI (protected health information) handling and data flows scoped by a BAA (business associate agreement).

*What does it mean by interceptors?*
The term refers to request/response interception in MCP pipelines. The use cases under exploration include PII redaction, compliance validation, content filtering and hallucination detection. The group gathers requirements here, and those may inform future specification work on middleware patterns.

*Is existing enterprise middleware part of that same topic?*
It appears under a separate one, MCP in enterprise architecture. That topic defines how MCP fits into the broader architecture of an organization, including integration with the middleware, data platforms and agent orchestration layers.

*Who receives the findings?*
The Enterprise IG gives structured input from enterprise practitioners to the Authorization IG, the Security IG, the Gateways IG and other groups. The input concerns enterprise-specific requirements.